A 😕 reaction on a pull request comment addressed to `@claude` signals that Claude Approvals did not fully carry out what the comment asked. Two requirements apply to these comments: the commenter has write access to the repository, and the text goes in a new comment on the pull request. Comments of this kind are the comment commands for Approvals, which include `@claude approve` and `@claude approvals rerun`.